**Q: I look after our Git repos, and a plant manager just installed Claude for Manufacturing. Presumably it drops the rates into some config file in the plugin's repo that I need to keep from being committed?**

It does not. Nothing in the plugin writes commercial rates, such as labor or burden, to a file in the repository, and no skill reads a rate from one. Rates come either from environment variables such as `MFG_BURDEN_RATE` or from the profile route, which keeps them in the plant's Claude memory.

A plant that takes the environment-variable route and prefers a local file can use one, because the repository's `.gitignore` covers `.env`.